**I'm a developer, not an admin, and I can't find any HIPAA option in the Claude Console. Where is it and who can turn it on?**

An organization admin has to do it. In an eligible organization, the admin opens the Data privacy page of the Claude Console (`platform.claude.com/data-controls/privacy`), then reviews and executes Anthropic's standard Business Associate Agreement (BAA). That enables HIPAA readiness for the Claude API directly in the Console. If you can't open the page or don't see the option, ask an admin to enable it for you.

The Console route uses the standard BAA. An organization that requires a negotiated BAA contacts the Anthropic sales team instead.